**The former operator service account after a replacement**

The operator service account is the service account that an OAuth app's requests authenticate as in Claude Platform OAuth linked billing (beta). Once you replace it, the old account, if it operates no OAuth app, can't bill customers: the Claude API answers its linked billing requests with `403 user_profile_not_billable`. An API key that isn't bound to a service account meets the same refusal. Fix the request itself by authenticating as the app's current operator service account or with a customer's access token. Asking the customer to link again changes nothing for this cause.